**Q: So one speakers scope lists everything, from fetching the speaker lineup to deleting someone, right?**

Not quite: the Zoom Events speaker APIs are divided between read scopes and write scopes. In the classic OAuth scopes reference of the Zoom plugin, part of Anthropic's knowledge-work-plugins repository, `zoom_events_speakers:read` and `zoom_events_speakers:read:admin` are described as "View event speaker information" and cover List speakers and Get a speaker. The pair `zoom_events_speakers:write` and `zoom_events_speakers:write:admin`, described as "Manage event speaker information", covers Create a speaker, Update a speaker and Delete a speaker. No single one of the four lists all five APIs.